**Nowhere to put the resolution for an airport signage editor**

The layout program for an airport's departure boards runs on a virtual display. Its developer has three values ready to hand to Claude: the resolution, the display's number, and a friendly label for the tool. No field seems to accept them.

With the computer use toolset, `computer_toolset_20260801`, none of them is sent. The entry has no size or display number because Claude's coordinates always refer to pixels in the screenshots that the application returns. It has no `name` because the toolset version fixes the names of its member tools, such as `screenshot` and `left_click`. Including `display_width_px`, `display_height_px`, `display_number` or `name` produces an `invalid_request_error`.

The resolution still matters inside the application. If screenshots are shrunk before being returned, Claude's coordinates have to be scaled back up before they are applied to the real display.